**Q: Tried to sign in to the Sentry MCP server from Claude Code. The browser never opened, and now I'm stuck. What next?**

Start the OAuth sign-in over from inside your Claude Code session. Open the MCP panel:

```text
/mcp
```

Select the server, `sentry` in this case, and choose `Authenticate` again. This retry is the step to take for any MCP server whose OAuth sign-in fails, and the panel lets you do it without leaving the session.

If the browser still doesn't open automatically, copy the URL shown in the terminal and open it manually. Approve the connection on the service's sign-in page. Once the sign-in succeeds, the server's status in Claude Code changes to connected.